**Two lookups I can't figure out in Terraform: turning a Slack ID into the Claude Tag ID, and seeing which settings a channel really ends up with. Any help?**

The single-item data sources in the Anthropic provider, `anthropic_beta_claude_tag_slack_channel` and `anthropic_beta_claude_tag_slack_workspace`, have an argument for each job.

For the ID, use `find_one_by`. It starts from Slack's own IDs and finds the Claude Tag ID, which begins with `slch_` for a channel or `slws_` for a workspace.

For the effective settings, set this on the data source:

```hcl
include_inherited = true
```

With that argument, the data source reads the settings that apply after inheritance, in place of the ones stored on that channel or workspace. The underlying Claude Tag API is in beta and restricted to Claude Enterprise organizations.